Finding where a trading or deal agreement departs from an investment firm's playbook, and drafting redlines, is work that Anthropic's guide "The AI investment firm" assigns to Claude. Claude compares the agreement with the playbook and flags each deviation. A ready-made command for this review comes with Anthropic's open-source legal plugin, which is built for Claude and Claude Code.